Handling large datasets "without limits" is a claim made in one listing in the Claude plugin marketplace. It promises "complete insights without context window restrictions," where the context window is the amount of material a model can hold at one time. No particular Claude model is named alongside the claim. The listing belongs to Coupler.io and attributes the capability to the Coupler.io MCP, with MCP standing for Model Context Protocol.